**Research agents in three stages**

Some questions cannot be answered from their own wording. To compare a company with its competitors, an agent has to go out and gather material, and what it should look up next depends on what it has just found. Research agents built with the Claude Agent SDK excel under these two conditions: the information is not self-contained, and the optimal workflow emerges during exploration. Besides competitive analysis, the pattern covers technical troubleshooting, literature reviews and investigative journalism.

The Claude Cookbook recipe "The one-liner research agent", published September 12, 2025, develops the idea in Python through three agents of increasing sophistication.

1. **The stateless research agent** runs one-line queries. "Stateless" means that nothing carries over between queries, which suits independent research tasks.
2. **The stateful agent with memory** holds a conversation across turns, so that an investigation can build on what it found earlier.
3. **The production module** turns the agent into reusable research functions that can be integrated into applications.

The second stage adds memory, and the third moves the work out of a learning notebook and into code that any Python script can use. All three remain single agents.

The next notebook in the Claude Cookbook series, on the chief of staff agent, takes the step from one agent to multi-agent orchestration with the same SDK. Three topics make up that step. A coordinating agent directs specialized subagents. Hooks and custom commands supply governance. Output styles are adapted to different stakeholders, with executives and technical teams as the contrasting audiences.